Amara owns a hair salon and gets more booking questions on Instagram than she can answer between clients. She uses GoHighLevel and wants an automated helper for those messages, but she worries that it would start replying the moment it exists.

The `create-ai-agent` skill in MakeBox's AI Agents for GoHighLevel plugin for Claude creates a new AI agent in GoHighLevel. It can make three kinds: a Conversation AI bot for SMS, web chat, WhatsApp, Instagram, Facebook or email, a Voice AI phone agent, or an Agent Studio agent. For Amara's messages, the fit is a Conversation AI bot for Instagram.

Her worry is covered by how the skill works, because the new agent is always created switched off or in suggestion mode. Turning it on is a separate step, handled by the `switch-agent-mode` skill, and the plugin switches an agent on only after her yes.